A founder of a small software company does all her own selling. She has an email cadence ready in Apollo.io, but filling it means searching for people, finding their addresses, saving them as contacts, weeding out duplicates and enrolling them. She would like one command for the whole chain.

The `sequence-load` skill covers that chain. It belongs to the partner-built Apollo plugin for Claude Code and Cowork, which lives in Anthropic's GitHub repository anthropics/knowledge-work-plugins. The skill finds leads that match her criteria and bulk-adds them to an Apollo outreach sequence, handling enrichment, contact creation, deduplication and enrollment in one flow. Enrichment here means looking up each lead's contact details through Apollo. She invokes it as `/apollo:sequence-load`, followed by a description of the people she wants and the name of the sequence that should receive them.